**How would I know if a model fallback in Claude Code left my session with a smaller context window?**

Two messages tell you, starting with Claude Code 2.1.286. That release improved the model fallback notice, shown when Claude Code falls back to another model, and the autocompact-thrashing error. Both now say when a fallback dropped the context window from 1M to 200K tokens. If you were working with a 1M window and see either message on 2.1.286, its text will state whether a fallback reduced the window to 200K tokens.